**Outcome-driven sessions: `web_search` and `web_fetch` are absent for the grader**

Outcome-driven sessions in Claude Managed Agents (beta) include a grader, and that grader runs without `web_search` and `web_fetch`. The web tool settings on the agent toolset do not alter this. Whatever is configured in `allowed_domains`, `blocked_domains`, `max_content_tokens` or `user_location`, and even when no domain restriction is set at all, neither tool is given to the grader.